Sunita, a site reliability engineer, finished the first deploy of the Vercel self-hosted sandbox demo from Anthropic's claude-quickstarts repository. Her function is live, yet Anthropic has not been told where to send events, and the secret she entered was only a placeholder.

She registers `https://<project>.vercel.app/api/webhook` in the Console under Manage -> Webhooks, for the event `session.status_run_started`. The registration has to be in the same workspace as the self-hosted environment. The Console issues a secret beginning with `whsec_...`, which she copies and uses to replace the placeholder before deploying again:

```sh
vercel env rm ANTHROPIC_WEBHOOK_SECRET production
vercel env add ANTHROPIC_WEBHOOK_SECRET production
vercel deploy --prod
```

From then on, each `session.status_run_started` delivery reaches the function, which verifies it with `client.beta.webhooks.unwrap()` and starts a Vercel Sandbox for each claimed session.